**`{}` as the value of `tags` on a remote session**

`{}` is what the Claude Compliance API (Claude Enterprise) puts in a remote session's `tags` field when no tags, such as a cost code, have been set. The same value has other causes, so it doesn't prove that a session is untagged. Those causes include the session being in a project, the session being stored under a customer-managed encryption key, and the session's organization not being eligible for tags. The list is not exhaustive.